A front-end lead worries that his team's formatter, which swaps double quotes for single quotes and tidies spacing, erases all trace of Claude Code's work from the numbers he reports.

It doesn't. PR attribution, the step in Claude Code's contribution metrics that compares a merged pull request's added lines with Claude Code sessions, normalizes lines. Two lines still match when the only differences are extra whitespace, quote style, or letter case. Heavier editing is treated differently: if developers rewrote a line by more than 20%, that line isn't attributed to Claude Code.

These rules apply in the analytics dashboard for Claude for Teams and Claude for Enterprise, where contribution metrics are in public beta and cover github.com repositories. Organizations using Zero Data Retention or customer-managed encryption keys can't use contribution metrics.